OpenTelemetry tracing gained native client support in version 0.1.0 (2026-10-14) of the google-cloud-sdk package, which lives in Anthropic's TypeScript SDK repository, anthropics/anthropic-sdk-typescript. The behavior depends on the app: if it registers a global tracer provider, the SDK uses that provider to create spans (the individual timed operations that make up a trace) after the upgrade. Those spans are exported together with the app's other traces. Tracing can be disabled by passing `openTelemetry: false` to the client or by setting `ANTHROPIC_OPEN_TELEMETRY=false`.